**Q: We have a skill set up through the Claude platform's Skills API and now we've changed it. I assumed I'd make a new version by sending a POST to `/v1/skills/{skill_id}`. Is that how it works, and how do I see the versions afterward?**

The path is one segment short. Create Skill Version is a **POST** to `/v1/skills/{skill_id}/versions`, with `/versions` after the skill's ID. To see the versions, call List Skill Versions, which is a **GET** on that same path:

```
POST /v1/skills/{skill_id}/versions    Create Skill Version
GET  /v1/skills/{skill_id}/versions    List Skill Versions
```

The shorter path, `/v1/skills/{skill_id}`, is the one used by Get Skill (**GET**) and Delete Skill (**DELETE**).